Pine Labs Payments Assistant, a Claude marketplace plugin connected to a Pine Labs merchant account, includes performance monitoring. What it checks under that heading is the merchant's transaction success rate over a recent window of time. As with the plugin's other payments data, the merchant asks Claude for the figure in plain language instead of switching between dashboards.